**I already use Managed Agents, so I assumed Dreams were switched on for me too. Wrong?**

Dreams have their own status. The feature, which lets Claude review past sessions and curate an agent's memory store in Claude Managed Agents, is a research preview, and the Claude API is the platform on which it's offered. To get in, request access with the form at https://claude.com/form/claude-managed-agents.

There are also two beta header values tied to the feature. One is `managed-agents-2026-04-01` and the other is `dreaming-2026-04-21`. Note that the dates differ: the Managed Agents value ends in 04-01, while the dreaming value ends in 04-21, which makes them easy to mix up when typing from memory.